**Postmortem: a contract-drafting agent kept rewriting its prompt cache**

*System:* an agent on the Claude API using Claude Sonnet 5.6, with a large shared prefix marked for prompt caching at the default 5-minute TTL (time to live).

*Symptom:* The review step that followed each long draft showed a large `cache_creation_input_tokens` value, meaning the prefix was written again instead of read. Short tool-calling steps never had this problem. The team was puzzled, because the review request went out within seconds of the draft finishing.

*Cause:* The team had been counting idle time from the end of the previous response. A cache entry's lifetime is measured from the start of the request that writes or reads it, so generation time is spent out of the TTL. A 4-minute generation leaves roughly 1 minute for the next request to begin. These drafts took about seven minutes, and the entry had expired before the draft was complete.

*Why short steps were fine:* Every cache read resets the entry's timer with no added charge for the refresh, on the 5-minute and the 1-hour TTL alike. Steps that started a minute or two apart renewed the entry each time and could have done so indefinitely.

*Fix:* A generation that runs past 5 minutes between reads puts the start-to-start gap into the 5-60 minute range, the one range where the 1-hour TTL's 2× write price is repaid. The marker was changed from the first form to the second:

```json
"cache_control": {"type": "ephemeral"}
"cache_control": {"type": "ephemeral", "ttl": "1h"}
```

*Caveat recorded:* On Claude Fable 5.2, Claude Fable 5.1 and their Mythos counterparts, a keep-alive request on the 5-minute TTL is usually the cheaper remedy for this gap, so the fix must be reconsidered if the agent moves to one of those models.